A model can answer correctly as of today and still lose the point if the eval's answer key is out of date. The risk arises for tasks built on facts that change, including library versions, API responses, prices, dates and current events. Finding out when the expected, or golden, answers were last verified is the safeguard. The audit checklist of Anthropic's eval-audit-and-sweep skill, stored as `references/audit.md` in the cwc-workshops repository, files this under "staleness."